**Q: What is the Fysigo plugin for Claude, and who can use it?**

Fysigo is a plugin listed in the Claude marketplace that lets you run your Fysigo coaching practice from inside Claude. It works through the Fysigo MCP connector, which is the link between Claude and the Fysigo app. With that connector in place, a coach can handle practice work such as training programs and client assignments from Claude.

There is an age condition: the Fysigo listing is marked "18+ only," so the plugin is for users aged 18 and over. The marketplace page has an "Add to Claude" button for adding it.